`download`, called through `client.organization.plugins.versions.with_streaming_response` in the Python SDK, opens a plugin version's archive from the Claude Enterprise Plugins API inside a `with` block. `response.stream_to_file` then writes the zip to disk.

```python
client = anthropic.Anthropic()

plugin_id = "plugin_01Hq3vX8kZcN2mB7pR4tY9wL"
version_id = "pluginver_01Km7tL4pR9xF5sU2zV3jP6q"

with client.organization.plugins.versions.with_streaming_response.download(
    version_id,
    plugin_id=plugin_id,
) as response:
    response.stream_to_file(f"{plugin_id}_{version_id}.zip")
```

Afterward, confirm that the zip opens. An incomplete download can still carry the status `200`, and the response does not state the archive's size.